The CB Insights plugin for Claude is built for people whose work involves private companies. Its Claude marketplace listing names three groups and gives each a goal: corporate strategists who are seeking acquisition targets, VCs (venture capital investors) who are screening deal flow, and business development teams that are looking for new partners.